**Recipe: a budget spreadsheet from the Messages API in four steps (Python)**

Agent Skills are bundles of instructions and files that Claude loads when a task calls for them. This recipe uses one to get an Excel workbook out of Claude Opus 5.6. Confirm first that your platform offers Agent Skills, since availability is platform-specific.

**1. See what exists.** Call `GET /v1/skills` to list the available skills. The endpoint takes no beta header. Anthropic's pre-built skills include `pptx`, `xlsx`, `pdf` and `docx`.

**2. Name the skill.** A pre-built skill is identified by a type, an ID and a version:

```python
skill = {"type": "anthropic", "skill_id": "xlsx", "version": "latest"}
```

**3. Send the skill and the code execution tool together.** The `skills` list inside `container` decides which skills are present in the execution container. The code execution tool is how they run. Each request that uses skills needs both parameters, including follow-up requests.

```python
response = client.messages.create(
    model="claude-opus-5-6", max_tokens=16000,
    container={"skills": [skill]},
    tools=[{"type": "code_execution_20260521", "name": "code_execution"}],
    messages=[{"role": "user",
               "content": "Build a monthly budget workbook for a small bakery"}],
)
```

**4. Fetch the output.** The `.xlsx` file is written inside the container, and the response identifies it with a file ID. Hand that ID to the Files API:

```python
workbook = client.files.download(file_id)
```

Without an SDK, the equivalent is `GET /v1/files/{id}/content`. If Claude produces several files, the response holds one ID for each, so download them one by one.

To produce a Word document instead, change `skill_id` to `docx` and adjust the prompt. The tool entry and the download step stay the same.